`getWebinarReport`, in the usage-reporting guide of the partner-built Zoom plugin for Claude, gathers webinar data from four endpoints under `https://api.zoom.us/v2/report/webinars/{webinarId}/` and runs the calls in parallel with `Promise.all`. The `participants` endpoint covers panelists plus attendees and is read from the `participants` field. The `absentees` response is read from `registrants`. Both `qa` and `polls` are read from `questions`.

```javascript
async function getWebinarReport(webinarId) {
  const [participants, absentees, qa, polls] = await Promise.all([
    getWebinarParticipants(webinarId),
    getWebinarAbsentees(webinarId),
    getWebinarQA(webinarId),
    getWebinarPolls(webinarId)
  ]);
  
  return { participants, absentees, qa, polls };
}
```